**Serving `file://` resources from an MCP server**

`file://` resources carry a security requirement for Model Context Protocol (MCP) servers. The 2026-07-28 revision of the MCP specification stated that servers MUST sanitize file paths when serving them, in order to prevent directory traversal attacks. The rule came in through PR #2465 and was listed among the minor changes since the 2025-11-25 revision.